**I'm preinstalling Claude Code and the remote server on our Linux SSH hosts for Claude Desktop. I just grab the newest of each, right?**

No, the versions depend on the Claude Desktop release that your devices will run. Find that release in the Claude Desktop release notes and write down two values. `Bundled Claude Code version` is the Claude Code version to install. `SSH helper version` is the version of the remote server, the program that Claude Desktop runs on the host for SSH remote sessions.

The match matters because, with `sshHostProgramsPreinstalled` set to `true`, Claude Desktop refuses Linux hosts that have no version that it accepts. Claude Desktop 19.39161.1 or later also accepts older copies, while earlier versions need exactly one version of each program.